**Q: I want my MCP app to show a row of product suggestions that people can swipe through sideways. Is there a starting template for that somewhere?**

The carousel template covers it. The widget-templates reference of the `build-mcp-app` skill, in the mcp-server-dev plugin of anthropics/claude-plugins-official, offers it for presenting multiple items with actions, such as product picks or search results, in a horizontal scroll rail. The `.rail` container is a flex row with `overflow-x: auto`. Its scrollbar is hidden two ways, with `scrollbar-width: none` and a `::-webkit-scrollbar` rule, and each card has a fixed 220px basis.

```html
<style>
  .rail { display: flex; gap: 10px; overflow-x: auto; padding: 12px; scrollbar-width: none; }
  .rail::-webkit-scrollbar { display: none; }
  .card { flex: 0 0 220px; border: 1px solid #ddd; border-radius: 6px; padding: 10px; }
</style>
<div class="rail" id="rail"></div>
```